Pinned seeds, sorted ordering and production sampling parameters are the three measures behind a deterministic setup for a Claude API eval. They address run-to-run variance unrelated to the system under test, which comes from unseeded randomness, stochastic simulators with no fixed seed, and unordered iteration that reaches the model or the grader. Timestamp-dependent paths add variance of the same kind. The sampling parameters to use are the ones intended for production.